**What organization sync reads, and with whose access**

Organization sync, the claude.ai feature that distributes an organization's plugins from a Git repository, reads the default branch of the marketplace repository. A marketplace repository is one with a `.claude-plugin/marketplace.json` file listing the plugins. The read goes through the organization's own GitHub or GitLab connection on claude.ai, whichever matches the host where the repository lives. Members need no access to the repository, and their personal Git credentials play no part.